While debugging a hook script, Omar printed the environment from inside a session and found that the certificate variable he had set on the runner was missing. His checkout script still saw it, so he suspected a bug.

Both observations are normal for a Claude Code self-hosted environment (public beta on Team and Enterprise plans) when sessions use Anthropic-managed git, which routes git through Anthropic, and the runner is v2.1.283 or later. With `GIT_SSL_CAINFO` set, git inside the session gets `http.sslCAInfo` configuration naming Omar's file in place of the variable. It also gets `http.<url>.sslCAInfo` entries that check Anthropic-managed git against the per-session certificate file, which the runner builds from the system CA bundle and his certificates.

A `command` hook starts with the session's environment, so it gets the same configuration. The `checkout` and `post-session` lifecycle hooks inherit `GIT_SSL_CAINFO` unchanged.